**I'd rather get an error than have the Claude API quietly shrink a picture that's too big. Possible?**

Yes. Set the `transformations` field on the image block, and an oversized image is rejected with an error. Without it, an image beyond the model's long-edge limit or visual-token limit is scaled down before processing to the largest size that fits the model's resolution tier. The aspect ratio is preserved, and the token cost is capped as a result.

One category never gets the automatic downscale. Screenshots and zoom images that you return to the computer use and browser use toolsets arrive as `tool_result` images, and the API answers an oversized one with a validation error. Your application has to resize those before returning them.